**Q: Our web app has a chat panel backed by an agent on the Claude API. When the agent calls a tool mid-conversation, our code has to respond. Should that handler spawn `ant` as a subprocess?**

Write the handler against an Anthropic SDK inside your application. Reacting to tool calls recurs on every turn, which makes it data-plane work, the dynamic side of the platform made up of sessions and events. The same goes for the rest of the loop: `sessions.create()` starts a session for each task, `events.stream()` delivers what happens in it, and `events.send()` passes events back. Anthropic's command-line tool `ant` reaches the same API, so a subprocess is possible, but the CLI is intended for relatively static resources such as the agent's definition and its environment.